"Where does the access token go?" asks a developer building a bookkeeping assistant for freelancers. He has written the agent definition, listed the invoicing tool server, and found no field for a secret. His fallback idea is a separate agent per freelancer with the token baked in.

Claude Managed Agents (beta) avoids that by splitting its MCP connector setup in two. Creating the agent declares each Model Context Protocol (MCP) server by name and URL only, with no tokens. Creating a session supplies authentication by pointing to a vault, a collection of credentials registered beforehand. In Python:

```python
session = client.beta.sessions.create(
    agent=agent.id,
    environment_id=environment.id,
    vault_ids=[vault.id],
)
```

One agent definition stays reusable and free of secrets, while every freelancer's session signs in with its own credentials. On Amazon Bedrock, AgentCore Gateways replace the server URLs.